**Who tests whether a plugin is useful**

Whether a plugin actually helps its users is something the developer has to find out before submitting it to the Claude plugin directory. The work has two parts: examining the output that the plugin produces, and seeing how it loads on each surface where people will use it. A clean automated report doesn't replace this testing. The directory's validation, run with the **Validate** button in the developer portal, and its post-submission scan examine only the plugin's construction, not its benefit to the people who install it.